**Hiring support in Anthropic's people operations plugin**

Recruiting moves through four stages in Anthropic's HR Plugin (`human-resources`): source, screen, interview and offer. Tracking and managing them is the job of the skill named `recruiting-pipeline`. For the interviews themselves, a structured plan with competency-based questions, scorecards and debrief templates comes from a second skill, `interview-prep`. Both are skills, so Claude applies them on its own when they are relevant to the work.